An energy company's analysts use an internal report-writing agent. A colleague has been assigned to review cases that Anthropic sends, and she asks where readable copies will show up. During setup, the developer filled in only the mandatory storage field.

A workspace with Enterprise Frontier Safeguards (EFS, in beta on Claude Platform) has a second, optional setting named **Safety Case and Transcript storage**. It chooses where Anthropic delivers Transcripts and Safety Cases for the team to read. The bucket can be selected there during setup or afterward, on the Data retention page of the Claude Console.

Leaving it at **Not copied to your storage** has a consequence. Safety Cases then reach the team only when the organization has access to the Safety Cases API. Without that access, the developer should select the bucket under this setting.